**We have a ZDR agreement with Anthropic. Which products does it cover?**

A zero data retention (ZDR) agreement applies only to three groups of products:

- Eligible Anthropic APIs
- Anthropic products that use your Commercial organization API key, including Claude Code accessed via the API
- Claude Code for Enterprise plans

Anything outside that list is not covered. The word "eligible" matters in the first item, and Anthropic's Developer Docs explain which APIs are eligible. For the covered products, Anthropic does not store inputs or outputs except where needed to comply with law or combat misuse or harm. It still retains User Safety classifier results, and for Covered Models it requires limited data retention and review as part of its safety work.